Each morning a digest email at a surveying firm lists who wants more Claude budget, and for every name the script makes a second lookup to learn the person's cap and spending. On Claude Enterprise, the Spend Limits API normally makes that lookup unnecessary. A spend limit increase request in `pending` status normally carries a live `spend_summary`, which shows the member's current effective spend limit and period-to-date spend while an admin decides. The digest can take it from the results of `GET /v1/organizations/spend_limit_increase_requests`. The template must cope with a missing value, though. On a pending request, `spend_summary` might be `null` if it could not be computed. On `approved` and `denied` requests it is `null`, so a digest entry for a decided request cannot get those figures from that field.